**Worked example: one request through an MCP tunnel**

A team runs an inventory MCP server in its private network and exposes it through an MCP tunnel on Claude Platform, a research preview feature. In tunnel terms the inventory server is an *upstream MCP server*, and it gets one subdomain under the team's tunnel domain. The team runs two containers: cloudflared, the tunnel connector, and the proxy, Anthropic's routing component.

**Before any request.** cloudflared dials out on port 7844 to the tunnel edge, the Cloudflare servers that carry the tunnel. The connection stays open. The team's firewall observes egress only.

**The request.**

1. Anthropic's back end sends the MCP request to the tunnel edge over outer mTLS.
2. The edge carries it down the already open connection to cloudflared. The request moves toward the private network, opposite to the direction in which the connection was dialed.
3. cloudflared passes it to the proxy on `localhost:8080`. Until now the edge and cloudflared have seen only ciphertext, because a second layer called inner TLS spans Anthropic's back end and the proxy.
4. The proxy terminates inner TLS, which makes it the first place in the team's network where the payload is readable.
5. The proxy, which validates that upstream IPs lie within an allowed range, routes the request by hostname to the inventory server.

**The response.** The inventory server answers the proxy, and the reply retraces the path in reverse: proxy, cloudflared, tunnel edge, Anthropic's back end.

The label "outbound-only" applies to the initial dial. It does not describe the requests that later arrive over that connection.